`/chrome` is the prompt box command for checking or managing the connection to Chrome in the Claude Code VS Code extension. It concerns the link between Claude and the user's browser. Assigning browser work is done differently: the user types `@browser` and then the task, for example testing a web app or reading console logs, having first checked the Claude in Chrome prerequisites.